Expecting duplicates, a developer at a music-lesson marketplace writes a function to choose between the company-wide number and the workspace's custom number whenever the same cap shows up twice for a Claude workspace.

The function has nothing to do. When the Rate Limits API lists `/v1/organizations/workspaces/{workspace_id}/rate_limits` with `include_inherited=true`, each group's `limits[]` contains every limiter type exactly once. A limiter type is a kind of cap, such as `requests_per_minute` or `output_tokens_per_minute`. The list covers all the types for which the organization has a value on that group, plus any type the workspace overrides. The `value` is the workspace's stored override where there is one, and the organization's number otherwise.

A dictionary keyed on `type` is therefore safe within one entry. One caution remains: an override can be stored above the organization's limit, and the lower of the two is enforced, so compare `value` with `org_limit`. The call needs Admin API credentials.